When a Claude request constrains output with a JSON schema, one thing is kept afterward: the schema itself, cached for up to 24 hours from its last use. Neither the prompt nor the output is stored. Tools marked `strict: true` share the grammar pipeline and are handled identically. This arrangement is the qualified zero data retention (ZDR) eligibility of structured outputs, which carries restrictions for Covered Models.